# Design note: planning bundles for Claude Tag federated connections

A federated connection lets Claude Tag authenticate to one of your systems with a short-lived signed identity token. Its reach in Slack is set by its bundle, the container that an admin applies to places, so the bundle layout is worth planning before anything is connected.

**Start from the places.** Decide whether each connection belongs in certain channels, in certain workspaces, or across all of Slack. Wherever the bundle applies, the connection applies too, subject to the limits for channels with guests and Slack Connect channels.

**The bundle choice comes up during connection.** The connect dialog for each type asks for a bundle and puts the connection in the one you choose or create there. Once the system is connected, you choose where the connection applies.

**Some types can be shared between bundles and some can't.**

| Connection type | Bundles |
| :- | :- |
| Gateway | Can be added to more than one |
| AWS role | Connected in one only |
| Authorization server | Connected in one only |

Suppose an engineering bundle and a support bundle both need the same internal APIs. A gateway in front of those APIs can be added to each. An AWS role connection can't be placed in both, so the single bundle holding it has to apply to every place that needs the role.

**Leave personal direct messages out of the plan.** Federated connections serve Slack channels, in which Claude uses your organization's agent identity. When a member who has connected a Claude account sends a one-to-one direct message, it runs under that person's own account, and federated connections don't work in it.